How can you tell that an AWS KMS key has been attached to a workspace on Claude Platform on AWS? The Claude Console displays **Workspace settings updated.**, and calls to the key are recorded in CloudTrail after the key takes effect. That message follows an irreversible confirmation: clicking **Save**, selecting a checkbox that says you have read the CMEK documentation, then clicking **Confirm**. This sequence attaches customer-managed encryption keys (CMEK).